**Am I right that with Splice in Claude I can just describe a sound in plain words to search for it?**

That's right. The Splice MCP Server, which Splice lists on the Claude marketplace, includes a tool called Describe a Sound that searches Splice's catalog of royalty-free samples through natural language. A music creator writes out what they are after, for example a warm, dusty piano loop, and the tool uses that description for the search. Splice's listing says the aim is "to find just the right sound." One condition to keep in mind is that Describe a Sound is labeled Beta. In the listing's set of tool names, the matching identifier is `describe_a_sound`.